An on-call operator gets a message that new Claude Code sessions won't start on the company's own runners. The runners look healthy, but she notices that a teammate stopped the gateway VM for maintenance an hour ago.

The two events are linked. When self-hosted runners are pointed at the Claude Code self-hosted Agent Proxy, which is in public beta, sessions reach their allowed hosts through it, and they don't start while the proxy is stopped. A stopped proxy is therefore the thing for her to fix.

There is one exception. A runner that sets this variable isn't held to the rule that sessions wait for a running proxy:

```
SELF_HOSTED_RUNNER_SKIP_AGENT_PROXY_CHECK=1
```

The variable is set on the runner, not on the proxy.